**The per-plugin CLAUDE.md in claude-for-legal**

`<plugin>/CLAUDE.md` in the `claude-for-legal` repository is a practice-profile template. The `cold-start-interview` skill copies it to this location on the user's machine:

```
~/.claude/plugins/config/claude-for-legal/<plugin>/CLAUDE.md
```

The file is not loaded as project context when the plugin is installed. `claude plugin validate` prints a warning about that, and the warning is expected. Contributors should not try to "fix" it by moving the template's content into a skill.